**Q: One of our engineers splits her time between the platform team and the data team. We run Claude apps gateway on AWS and bill Bedrock usage per team. Can she decide which team pays for a given session?**

Yes. This assumes your Claude apps gateway deployment already splits Amazon Bedrock spend by team with application inference profiles, where each team has its own model id in `gateway.yaml`. Treat the pair of teams as a unit: create an IdP group for the combination, such as `team-platform-and-data`, put her in it, and give that group a policy of its own under `managed.policies` in `gateway.yaml`. That policy allows both teams' model ids and sits above the single-team policies. She then chooses the paying team per session by starting Claude Code on that team's id, for example `claude --model data-claude-opus-4-8`.